No file or folder is ever deleted by this connector, according to its Claude marketplace listing, even though it can rearrange a user's content in other ways. Renaming, moving and copying files, creating new folders and uploading notes written by Claude are all supported. The connector in question is the one for Voltn, the European file sharing and collaboration platform.